**Q: In Claude Enterprise, how do roles and groups relate? I expected groups to be defined inside our Enterprise organization next to the roles.**

They sit at different levels. Within a Claude Enterprise organization, the kind used for Claude apps such as claude.ai, each member holds one organization role. Examples are primary owner, organization owner, and user.

Groups are what connect members to custom roles, and they belong to the parent organization. The parent is the organization that a company with Claude Enterprise normally has above its linked organizations.

So the single Claude Enterprise organization role is the member's role in that organization, while a custom role reaches members by way of a group owned by the parent.